After years of review tools that buried him in doubtful warnings, a game developer wants feedback limited to issues that a reviewer is fairly sure about, checked against his project's own rules. The `code-reviewer` agent in Anthropic's Feature Development Plugin reviews code for bugs, quality issues and project conventions. Its focus areas include bug detection, code quality, and compliance with project guidelines in CLAUDE.md. It also applies confidence-based filtering, which the plugin's README describes as "only reports high-confidence issues ≥80". The agent is triggered automatically in Phase 6 (Quality Review) of the `/feature-dev` workflow. He can also call it manually after writing code, with a request such as "Launch code-reviewer to check my recent changes".